**Q: After we enabled 1M context, a user's very first message in Claude Desktop fails with a 400 reading `upstream rejected the request`. I thought the app fell back to a smaller window by itself.**

The fallback depends on the error text. When an LLM gateway rejects the `context-1m-2025-08-07` value in the `anthropic-beta` request header, there are two outcomes:

- **The `400` message contains `context-1m-2025-08-07`**: the session sends the request again without the value and assumes a 200K-token context window.
- **The `400` carries only the gateway's own text**, such as `upstream rejected the request`: the session doesn't remove the value, and the user's first message fails.

If a rejected header value caused your error, you're in the second case. To use the 1M window with `supports1m` or a model marked as 1M, have the gateway accept the header value.